Priya runs a logistics agent built on the Claude Agent SDK, and one of her custom tools (functions she defines for Claude to call) queries a carrier service that goes down now and then. She worries that a single crash in that function will kill the whole query, so she has started sketching a restart loop around it.

That loop isn't needed for handler errors. Custom tools run on the SDK's in-process MCP server, which catches uncaught exceptions and hands them back to Claude as error results. The agent loop keeps going.

Her real choice is what Claude reads. If she lets the exception escape, Claude gets the raw exception message. If she catches it and returns `isError: true` in TypeScript or `"is_error": True` in Python, Claude gets text she wrote. Either way, the handler error doesn't make the query fail.